**Memory works but skills are unreadable in Terraform**

A login that handles Claude Managed Agents memory stores and memories without trouble may still be unable to read a skill. The Anthropic Terraform provider on the Claude API acts with the signed-in person's role, and memory resources ask for no developer role. Switching to a workspace-scoped personal key doesn't remove the dependence on role, which applies to that key on skills and even on reading environments. With a login, any access to `anthropic_skill`, reads included, starts at the developer role.